Switching to a faster model like Claude Haiku 5.5, cutting tokens from the prompt and the output, and streaming the response as it is generated all address one problem on the Claude API: the wait while the model handles a prompt and produces its answer. Model size, prompt complexity, and the infrastructure behind the model and the point of interaction are among the things that shape this wait. The name for it is latency.